**I've got a JWT for the Zoom Meeting SDK on Windows. Can I call the auth method first and attach my listener afterwards?**

No, the listener goes on first. The Windows Meeting SDK skill of the partner-built Zoom plugin, in Anthropic's knowledge-work-plugins repository, registers it with `SetEvent` before calling `SDKAuth`. Include `<auth_service_interface.h>`, get an `IAuthService*` from `CreateAuthService`, and put the token in `AuthContext.jwt_token`. In this excerpt, `jwtToken` is a `std::wstring`, `AuthServiceEventListener` is the skill's own listener class, and `OnAuthenticationComplete` is the function it calls on success:

```cpp
IAuthService* authService = nullptr;

CreateAuthService(&authService);
authService->SetEvent(new AuthServiceEventListener(&OnAuthenticationComplete));

AuthContext authContext;
authContext.jwt_token = jwtToken.c_str();

SDKError err = authService->SDKAuth(authContext);
```

The callback fires only if a Windows message loop is running.